Rate limits, dollar caps and allowed models are set for each seat tier through SCIM group mappings, SCIM being a standard for provisioning users and groups. For single sign-on, an agency brings its own identity provider and completes the setup itself in the admin portal. Both arrangements are features of Claude for Government, Anthropic's platform for federal and state agencies.